# Sensitivity analysis, Monte Carlo simulation and scenario planning compared

Besides discounted cash flow analysis, the `creating-financial-models` skill in Anthropic's claude-cookbooks repository has three capabilities, each with its own inputs and outputs.

| | Sensitivity analysis | Monte Carlo simulation | Scenario planning |
|---|---|---|---|
| Purpose | Tests how key assumptions affect valuation and identifies critical value drivers | Models uncertainty in key inputs | Builds best, base and worst cases |
| Inputs | Base case model, variable ranges to test, key metrics to track | Probability distributions for uncertain variables, correlation assumptions between variables, number of iterations | Scenario definitions and assumptions, probability weights, key performance indicators |
| Outputs | Sensitivity tables of value ranges, tornado chart, break-even analysis, charts showing relationships | Probability distribution of valuations, confidence intervals, statistical summary, risk metrics | Scenario comparison table, probability-weighted expected values, decision tree visualization, risk-return profiles |

The input lists differ in how they describe uncertainty. Sensitivity analysis asks for ranges to test against a base case, and its tornado chart ranks the key drivers. Scenario planning asks for defined scenarios, with probability weights for them. Monte Carlo simulation asks for probability distributions, together with assumptions about how the variables are correlated.

Monte Carlo simulation is the one whose inputs include an iteration count, which the skill puts at typically 1,000-10,000. Its confidence intervals are given at levels such as 90% and 95%. The statistical summary reports the mean, median and standard deviation, and the risk metrics include value at risk (VaR) and probability of loss.